`Tool*` and `BetaTool*` are the two naming patterns for tool definition classes in the Anthropic C# SDK for the Claude API. Classes named `Tool*` are in `Anthropic.Models.Messages` and serve non-beta calls through `client.Messages.*`. Classes named `BetaTool*` are in `Anthropic.Models.Beta.Messages` and serve beta calls through `client.Beta.Messages.*`. The non-beta namespace additionally holds `ToolUseBlock` and `ToolResultBlockParam`.

```csharp
using Anthropic.Models.Messages;      // Tool*, ToolUseBlock, ToolResultBlockParam
using Anthropic.Models.Beta.Messages; // BetaTool*
```